An analyst at a consultancy added up thirty daily user counts for one Claude add-on and got a number larger than the company's headcount. People who used it on many days were counted many times.

Range-rollup mode on the Claude API's beta Get Plugin Usage endpoint avoids that. Sending `starting_date` to `GET /v1/organizations/analytics/plugins` aggregates over the window: addable counters are summed across days, but a distinct count is never summed where summing could double-count. Depending on the field, the range value is recomputed exactly over the window, approximate with typical error under 2%, null, or, for creation-event counts whose per-day values cannot overlap, a per-day sum that is itself exact. On this endpoint, `distinct_user_count` and `install_count` are recomputed as exact distinct counts over the window.